Whether AWS or Anthropic should operate the service is the question that separates two ways of using Claude on AWS. AWS-managed infrastructure with AWS-native authentication, billing and security boundaries describes Claude in Amazon Bedrock, on the `bedrock-mantle` endpoint. Operation by Anthropic with billing through AWS Marketplace describes Claude Platform on AWS. A team whose goal is to run agents on Amazon Bedrock should look to a third name, Claude Managed Agents for Amazon Bedrock.